After his admin connected Claude's server-side tracing, a developer at a property-listings site sees `anthropic.messages.create` twice per request and assumes his Python code is sending duplicate calls.

The two OpenTelemetry spans describe one request. The Claude SDK emits a CLIENT span, and the Claude API emits a SERVER span with the same name, parented under it by the `traceparent` header. API spans (beta, Claude API only, delivered through a Console telemetry destination) arrive with `service.name=claude-platform`, and filtering on that value shows only them.

Under the SERVER span of a Messages API request sits one INTERNAL span per step:

- `anthropic.model_request` for each model run, with `gen_ai.usage.*`
- `anthropic.tool_use <name>` for each server-tool use, such as `web_search`, or `anthropic.mcp_tool_use <name>` for the MCP connector
- `anthropic.compaction`, with its own usage, when context compaction ran

The CLIENT, SERVER and model-request spans report the same usage, so he counts tokens from one source per request.